**Has Anthropic shown a worked example of Haiku, Sonnet and Opus on the same task, with costs?**

Claude Academy ran one as a demo in August 2026. Meridian, a fictional engineering consultancy, used one prompt to pull three fields out of each of 50 project reports. A task counted as completed only with all three fields right. Run cost is the total of all calls, and the last column divides it by completed tasks:

| Model | Completed | Run cost | Cost per completed task |
|---|---|---|---|
| Claude Haiku 4.5 | 42 of 50 | $0.0380 | $0.0009 |
| Claude Sonnet 5 | 50 of 50 | $0.0984 | $0.0020 |
| Claude Opus 5 | 50 of 50 | $0.2323 | $0.0046 |

Costs use the rates listed in August 2026. The results belong to that prompt and those cases, and they will differ on newer models.